**My test session ran, but the self-hosted Agent Proxy's log has no trace of it. How is that possible?**

The session may be connecting directly and skipping the proxy. That can happen when a `claude` doesn't support the Agent Proxy, or when a wrapper doesn't pass the runner's environment through. Check the runner's Claude Code version, and also any `claude` that a wrapper script or lifecycle hook starts. The fix has three parts: update each `claude`, have each wrapper pass the runner's environment through, and apply the runner egress rule. The proxy's log is JSON lines on standard error or in the file that `SELF_HOSTED_AGENT_PROXY_LOG_FILE` names, and forwarded requests show up there as `agent_proxy_forward_complete` lines, except relayed GitHub traffic and WebSocket connections to the Anthropic API.